**A colleague changed the cost code on a long-running Claude Code session last week. Will last month's numbers shift when I rerun the report?**

No. In Usage and Cost Analytics API reports with chat and session tags, earlier usage keeps the tag value it had when someone later changes the tag. The same holds when a chat or session is moved into or out of a claude.ai project, with one exception: some older usage is handled differently after a move.

Chat and session tags are labels for work outside projects, and the reports that count them are in beta for eligible Claude Enterprise organizations.